**Q: I'm writing my first MCP client that talks to a protected server over HTTP. Can I just send the user to the login page, or is there a setup step first?**

There is a step first. Under the Model Context Protocol (MCP) authorization specification, version 2026-07-28, your client MUST obtain a client ID before it starts the authorization flow. Three registration mechanisms can provide one: Client ID Metadata Documents, pre-registration, or Dynamic Client Registration. The specification defines a selection priority among them. Be aware that Dynamic Client Registration is deprecated. It remains only for backwards compatibility with authorization servers that don't support Client ID Metadata Documents, which clients and authorization servers SHOULD support. These rules cover HTTP-based transports; STDIO implementations should instead retrieve credentials from the environment.